**tres-data-collection-commit**, a skill in the TRES Finance plugin for Claude Code, is the second step of the Tres Finance customer onboarding flow. The flow has three steps:

1. `tres-wallets-upload` registers the wallets in Tres.
2. `tres-data-collection-commit` runs the commit, the data collection run, so that Tres fetches the on-chain state.
3. `tres-asset-balance-validation` cross-checks the collected balances against DeBank.

The skill therefore sits between wallet upload and balance validation.